# Worked example: a page body in Confluence storage format

Storage format is Confluence's XHTML representation of a page body. As the confluence plugin in Anthropic's claude-tag-plugins repository describes it, headings, text and lists are plain HTML, while macros and resource links use elements in the `ac:` and `ri:` namespaces. This body combines both kinds:

```xml
<ac:structured-macro ac:name="toc"/>
<h2>Section</h2>
<ac:structured-macro ac:name="info"><ac:rich-text-body><p>Heads up.</p></ac:rich-text-body></ac:structured-macro>
<ac:link><ri:page ri:content-title="Other Page" ri:space-key="ENG"/></ac:link>
<ac:link><ri:attachment ri:filename="diagram.png"/></ac:link>
<ac:image ac:width="600"><ri:attachment ri:filename="diagram.png"/></ac:image>
<ac:link><ri:user ri:account-id="ACCOUNT_ID"/></ac:link>
<ac:structured-macro ac:name="code">
  <ac:parameter ac:name="language">python</ac:parameter>
  <ac:plain-text-body><![CDATA[print("hi")]]></ac:plain-text-body>
</ac:structured-macro>
<ac:task-list><ac:task><ac:task-status>incomplete</ac:task-status><ac:task-body>Do the thing</ac:task-body></ac:task></ac:task-list>
```

The self-closing `toc` macro produces a table of contents. The `info` panel keeps its content in `<ac:rich-text-body>`, as an `expand` block does, although `expand` also takes a `title` parameter. The `code` macro differs: it takes a `language` parameter and holds its text as CDATA inside `<ac:plain-text-body>`.

Each `<ac:link>` wraps a resource, which here is another page, an attachment and, for a mention, a user's account ID. The same `<ri:attachment>` element inside `<ac:image>` displays the file as an inline image. A task list nests `<ac:task>` elements, each with a status and a body.

Confluence's async conversion endpoint, `POST /rest/api/contentbody/convert/async/{to}`, can turn a `storage` body like this one into `atlas_doc_format`, `editor`, `export_view`, `styled_view` or `view`. In the other direction, both `atlas_doc_format` and `editor` convert to `storage`, and `atlas_doc_format` also converts to `editor`, `export_view`, `styled_view` and `view`.